**Keeping one client's files out of another's work in ip-legal**

By default, a skill in the ip-legal plugin (Anthropic's claude-for-legal repository) that is working on one client matter does not read any other matter's folder: work in matter A never touches `matters/B/`. The matter-workspace skill states this without exception and describes it as the confidentiality guarantee that the setting exists for. The setting is a flag in the practice-level CLAUDE.md, left `off` unless changed, called `Cross-matter context:`.